**How to write an index summary of a sublease with the Claude API (Python)**

In the Claude Cookbook's Summary Indexed Documents pattern, each document gets a short summary that is later scored against queries. These steps produce that summary with `claude-sonnet-5-5`.

**1. Name the aspects to cover.** The sublease prompt lists six: parties involved, property details, term and rent, responsibilities, consent and notices, and special provisions.

**2. Fix the format.** Ask for bullet points nested under an XML header for each aspect, and show a sample:

```
<parties involved>
- Sublessor: [Name]
// Add more details as needed
</parties involved>
```

**3. Handle gaps.** Tell Claude to write "Not specified" for any information that the agreement does not state explicitly.

**4. Send only the opening text.** Insert `content[:2000]` into the prompt instead of the full agreement. The summary feeds an initial ranking, which needs little information.

**5. Mark the boundaries.** Instruct Claude to wrap the entire summary in `<summary></summary>` tags, and pass the closing tag as a stop sequence. Then remove everything up to and including the opening tag. Here `get_text` is the Cookbook's helper that returns the text of a response.

```python
response = client.messages.create(
    model="claude-sonnet-5-5",
    max_tokens=8192,
    messages=[{"role": "user", "content": prompt}],
    stop_sequences=["</summary>"],
)
summary = get_text(response).split("<summary>", 1)[-1].strip()
```

**6. Run it at ingestion.** In the `LegalSummaryIndexedDocuments` class, `generate_summaries()` applies this logic to every document stored with `add_document`, so the summaries exist before the first query.